**Need my Managed Agents coding agent to start writing tests. Must I create a whole new agent in Ruby?**

No, update the one you have. `client.beta.agents.update` in the Ruby SDK takes the agent ID as a positional argument, then the agent's `version`, then whichever fields you are changing:

```ruby
updated_agent = client.beta.agents.update(
  agent.id,
  version: agent.version,
  system_: "You are a helpful coding agent. Always write tests."
)
puts "New version: #{updated_agent.version}"
```

The system prompt keyword keeps its trailing underscore, `system_:`, just as it does at creation. Because Claude Managed Agents are immutable per version, a change like this yields a new version rather than altering the old one, and its number is available as `updated_agent.version` on the returned object.